**Who can use the API for configuring Claude in Slack? Any organization with an API key?**

Only Claude Enterprise organizations. The API in question is the Claude Tag API, a beta that changes and audits the settings of Claude Tag (Claude as a Slack teammate) for channels and workspaces. An eligible organization also needs Claude Tag set up with at least one Slack workspace or Enterprise Grid, and an Enterprise Admin API key from the primary owner with the `read:claude_tag` scope, plus `write:claude_tag` for changes. Every request carries the `experimental-claude-tag-2026-10-21` beta header, which the SDK and the `ant` CLI send for you. Enterprise organizations with a restricted compliance configuration, such as zero data retention, are limited to `GET` and `DELETE` requests.